Salon booking software offered to many independent shops includes a Claude-based assistant that each shop's staff chat with directly. The vendor's developer wants a feed showing when Anthropic employees view that traffic and plans simply to ask for it, as a single-company customer would.

The feature is Access Transparency, which writes human views as `anthropic_access` events to the Compliance API Activity Feed. For platform deployments that serve Claude to their own end users, it is not available on request. A different route exists: attaching a customer-managed encryption key (CMEK) can turn it on.

One case follows other rules. A platform that offers Enterprise Frontier Safeguards to its customers falls under separate guidance on when and where Access Transparency turns on. Before scheduling any work, the developer should contact the vendor's Anthropic account representative to discuss the use case.